Rate-card arithmetic is the zero-run filter of a Claude cost-reduction search. The developer takes the prices on the rate card and works out on paper what candidate configurations would cost, before spending on any eval. The calculation can exclude whole configurations without a single eval run.